**Live inventory lookups with citations: how many hits to hand back?**

*Stock data shifts minute to minute, so I can't load it ahead of time. If I give Claude a search tool through the Claude API, is that the right pattern, and should it dump all 200 matches so nothing gets missed?*

The pattern is right, but the dump isn't. Tool-based search, where your custom tool answers Claude's call with `search_result` blocks inside the `tool_result`, is the method meant for real-time searches and dynamic RAG (Retrieval-Augmented Generation) applications.

Trim the response to the most relevant matches, since returning everything risks overflowing the context. Also plan for failures by returning an appropriate message when a search goes wrong, and keep in mind that a `tool_result` holding search results may contain no other block type.